Ahead of a screen-share with his director, a developer at a moving company wants to know what he'll be asked once he begins the steps that follow Anthropic's approval. The company has a quote chatbot on its website and a dispatch helper for employees, each in its own organization.

On Claude Platform, setup for Enterprise Frontier Safeguards (EFS, in beta) happens in the Verification Portal at portal.anthropic.com. Under **Programs**, he opens **Enterprise Frontier Safeguards** and clicks whichever setup button it shows, such as **Finish setup**.

The prompts ask two things about each organization: how it's used, and whether it processes PHI (protected health information). The use must be answered by real use. Products for people outside the company, like the quote chatbot, count as **Customer use**, and the company can't undo that selection itself. He should have these answers settled in advance and stop when the terms appear.